"Failure indicators" is the name that the pitch-deck skill's PowerPoint XML Reference, in anthropics/financial-services, gives to signs that text was created on a slide where a table object was intended. It lists four of them: `|` characters visible between values, columns that misalign when content length varies, tab characters (`\t`) used for spacing, and multiple text boxes arranged to look like a table.